**Preserved-thinking captures and version control**

A preserved-thinking capture holds the Claude API request bodies of real conversations, recorded to find out why a model such as Claude Haiku 5.5 loses the reasoning in earlier `thinking` blocks. The text inside is what end users actually wrote and received. It cannot be redacted, because the API's preserved-thinking check compares bytes and masked content would break the measurement. A capture must therefore never be committed. It lives outside the repository or in a location that version control ignores, and it is deleted when the migration work ends.